# Four onboarding mistakes compared

The onboarding reference of the hiring-screener skill, in Anthropic's Small Business plugin, describes several ways a business can go wrong with a new hire. The assessments below are the reference's own.

| Mistake | Consequence | What the skill calls for |
|---|---|---|
| Guessing a classification | A real liability | Referral to the owner's accountant or counsel |
| A bad first day | The most common cause of a hire not sticking | A specific, timed day-one schedule |
| Skipping the day-30 review | Regret at month six | An assessment against the hiring rubric |
| Missing early questions | Knowledge base gaps stay uncaptured | A running list for the owner |

Classification is the question of whether a role is employee or contractor, exempt or non-exempt. When the answer is genuinely unclear, Claude is told to say so and point the owner to a professional, because the skill is not the place to decide it.

The bad first day is described as entirely preventable. Almost always the hire's access fails to work and nobody knows what the person should be doing.

Day 30 is the moment to address a mismatch, and the reference says most small and medium businesses skip it. The review applies the same rubric criteria that got the person hired, this time with evidence from actual work.

Early questions matter because each one that a new person had to ask exposes a gap in the knowledge base. The reference regards a new hire as the best auditor of standard operating procedures (SOPs) a company will ever have, though only for about a month. Once the hire is settled, it also recommends feeding back which rubric criteria predicted performance and which did not matter, so that the next hire's rubric improves.